# Decision guide: should your district set up a Claude for Teachers organization?

**Does price favor one route?** It doesn't. Verified US K-12 educators pay nothing for Claude for Teachers through July 30, 2028, whether each teacher signs up individually or the school or district creates an organization for everyone.

**Does the organization change usage?** Staff in a school or district organization receive the same usage allowance as an individual Claude for Teachers account.

**Do you need accounts for students?** Neither route provides them. Claude for Teachers serves educators, and student accounts fall outside the offering.

**An organization fits when the district wants any of the following:**

- *One acceptance of terms.* A single set of K-12 terms and a data processing agreement is accepted once and covers everyone.
- *Central administration.* The standard Enterprise admin controls are included: verified domains, single sign-on (SSO), automatic account creation, roles, usage, and the Compliance API.
- *Control over what staff can use.* Admins choose which features, models, and connectors are enabled.
- *One home for existing accounts.* The organization has a way to bring in teacher accounts that already exist on its domain. Plan that step carefully, since not everything can move and accounts that take no action are deleted after the migration deadline.

**Which products would staff receive?** The organization provides the full Enterprise product at no cost. That means Claude on web, desktop, and mobile, together with Claude Code, Cowork, and Claude Design, subject to what admins enable.